Zoom Whiteboard for Claude, a Claude marketplace plugin for making and managing Zoom whiteboards, goes beyond its general `create_a_whiteboard` tool with three creation tools tied to a specific purpose. Each tool's name states the use it serves: one for brainstorming, one for meeting summaries and one for strategy analysis.

```
create_a_whiteboard_for_brainstorming
create_a_whiteboard_for_meeting_summary
create_a_whiteboard_for_strategy_analysis
```